**Q: Claude commented that we've "reached its monthly code review spending cap". Are reviews done for the month?**

Only if nobody raises the limit. A "⚠️ Code review skipped" comment containing "has reached its monthly code review spending cap" means the monthly spend limit for Code Review was reached, so this review was skipped. If the limit stays where it is, reviews resume at the start of the next billing period.

To get them sooner, ask an Owner to raise the limit. Once there is budget again, someone with write access to the repository can comment `@claude review` on the pull request to get the review that was skipped.